An engineering manager at a cosmetics brand is writing a one-page cheat sheet for new hires. She wants a short list of what they can type in Claude Code while working on the company's store agent.

The commerce-builder plugin from Anthropic's anthropics/commerce-agents repository has exactly four commands:

```text
/scaffold-commerce-agent
/add-commerce-flow <flow>
/author-commerce-evals
/review-commerce-agent
```

`/scaffold-commerce-agent` creates a shopping agent, a merchant agent, or both on the repository's reference packages after an interview about the stack. `/add-commerce-flow <flow>` takes the flow as its argument and adds one shopping or merchant flow to an existing agent. `/author-commerce-evals` builds the eval suite, including a replay gate for CI. `/review-commerce-agent` compares an agent that is already running with the reference and converts the rows the user picks. Typing is optional, since each command also loads when a conversation matches its description.